A person with more than one Claude account needs to decide which one should carry their public @name before picking it, because the name stays with that account and can't be changed or transferred afterward. Selling it isn't allowed either, and each account gets only one. This @name is the Claude username, a beta feature on Ultra plans. It isn't proof of identity and isn't owned by the holder; Anthropic keeps the ability to change it, remove it, or reassign it.